Routing Claude Code through a gateway or proxy with an `ANTHROPIC_*BASE_URL` variable leaves tool-input streaming disabled by default, so lengthy file writes may seem stuck. To have tool inputs stream in that configuration, set the environment variable `CLAUDE_CODE_ENABLE_FINE_GRAINED_TOOL_STREAMING` to `1` and start a new conversation, since the change applies to new conversations.

```json
{
  "env": {
    "CLAUDE_CODE_ENABLE_FINE_GRAINED_TOOL_STREAMING": "1"
  }
}
```